**How to get back into an earlier Claude Code session**

These steps use features from Claude Code releases of April 2026.

1. **Give the session a title.** Use `/rename` inside the session, or pass `--name`. Version 2.1.101 (April 10, 2026) improved `claude -p --resume <name>` so that it accepted titles set in either way:

```bash
claude -p --resume billing-refactor
```

Here `billing-refactor` is a title that you chose earlier.

2. **Or browse for it.** Run `/resume` to open the picker. Version 2.1.108 (April 14, 2026) made the picker default to sessions from the current directory. If the session belongs to another project, press `Ctrl+A` to list all projects.

3. **Catch up.** Version 2.1.108 also added recap, a feature that provides context when you return to a session. It was configurable in `/config`, and `/recap` invoked it by hand. In that version, a user with telemetry disabled could force it with `CLAUDE_CODE_ENABLE_AWAY_SUMMARY`. Version 2.1.110 (April 15, 2026) then enabled recap for users with telemetry disabled, with an opt-out through `/config` or `CLAUDE_CODE_ENABLE_AWAY_SUMMARY=0`.

4. **Step back if needed.** When the session went in a direction that you no longer want, `/rewind` is the command to use. Version 2.1.108 made `/undo` an alias for it, so either name reaches the same command. A similar pairing arrived a day earlier, when 2.1.105 (April 13, 2026) made `/proactive` an alias for `/loop`.